**Collecting blocks across several paused batch responses**

Say a turn has paused twice, in two consecutive Claude Message Batches. The request in the third batch gathers the blocks from both responses' `content` field (`Content` in C# and Go) and places them together at the end of the request. Claude can't carry on without what it already produced. If neither response completed a block, skip the addition entirely. Otherwise, the Resumable Messages beta expects the gathered blocks in a single `assistant` message.